Updating models after earnings and reconciling positions and cash are routine tasks that take up a lot of time at investment firms. Anthropic's view is that if Claude does the first pass on work of this kind, staff can spend a larger share of their time making the decisions that determine returns and then executing them. Anthropic presents this reasoning in its guide "The AI investment firm".